An automated dependency update merged last month already moved a climbing gym's class-description writer to the first major release of its Python client for Claude. Nobody revisited the code afterwards, and a rarely used admin script still imports names from the 0.x days. The developer assigned to "do the upgrade" wonders where to begin.

The version change is done. When a project is already on 1.x of the `anthropic` Python SDK, the dependency bump is skipped and the task becomes a call-site cleanup. The declared requirement and this command confirm the state:

```bash
python -c "import anthropic; print(anthropic.__version__)"
```

From there he searches for leftovers such as `completions.create`, `HUMAN_PROMPT` and `LegacyAPIResponse`, all removed in 1.x, and checks his list against `pyright` or `mypy` output.